# Which Claude financial services add-on fits your desk?

Anthropic's open-source financial services plugins for Claude consist of a core financial analysis plugin plus add-ons for particular lines of work. Everyone adds financial analysis first, since the add-ons build on it. The choice after that depends on what you produce.

**You prepare a company for sale or model a combination.** Choose the investment banking plugin. Its drafting covers CIMs (confidential information memorandums), teasers, and process letters, and it also assembles buyer lists, runs merger models, and produces strip profiles.

**You publish views on stocks.** The equity research plugin fits. It writes earnings updates and initiating coverage reports, keeps track of catalysts, and screens for new ideas.

**You buy companies and watch over them afterward.** Pick the private equity plugin. Deal sourcing and screening, due diligence checklists, investment committee (IC) memos, and monitoring of portfolio company KPIs all belong to it.

**You keep a fund's books.** Fund administration is the add-on for this role. It reconciles the general ledger and traces breaks, prepares accruals and roll-forwards, writes variance commentary, and ties out net asset value (NAV).

**You process know-your-customer paperwork.** The operations plugin parses KYC documents and checks them against a rules grid.

Someone whose week spans more than one of these descriptions can add more than one add-on. A banker who also writes earnings notes, for example, would add financial analysis, then investment banking and equity research.